GitBook is a plugin listed in the Claude Marketplace at claude.com/marketplace/plugins/gitbook. Its listing describes it as a "comprehensive skill for GitBook documentation." With it, Claude can create, manage and author GitBook sites end-to-end, working through the GitBook MCP, the REST API and Git Sync. The plugin's scope also extends to OpenAPI reference docs and to GitBook integrations.